A team building Zoom video chat in React Native or Flutter has to pair the Zoom Video SDK with an interface of its own, because no pre-built UI exists for either framework. Web, iOS and Android teams do have one: the Video SDK UI Toolkit. The Zoom plugin in Anthropic's knowledge-work-plugins repository points Android developers to zoom/videosdk-uitoolkit-android-sample, iOS developers to zoom/videosdk-zoom-ui-toolkit-ios, and web developers to the `@zoom/videosdk-zoom-ui-toolkit` package.